# Decision guide: which key reads a Plugin version?

Get Plugin Version is the Claude API endpoint that retrieves one version of a Plugin. It belongs to the Plugins API, which only Claude Enterprise organizations can use (not Claude Platform/Claude Console organizations, and not those with HIPAA readiness enabled). Three credentials are accepted:

| Key type | Scope | Condition |
|---|---|---|
| Admin API key | `read:plugins` | None |
| Admin API key | `read:org_audit` | None |
| Compliance Access Key | `read:compliance_org_data` | Accepted only while the Compliance API is enabled |

**To read Plugins in the organization where the key was created,** any of the three credentials will do. The `organization_id` query parameter is optional in this case.

**To read a child organization,** the key needs two properties. It must hold `read:org_audit` or `read:compliance_org_data`, and it must have been created for all of the parent organization's linked organizations. With such a key, set `organization_id` to the child's UUID or its `org_`-prefixed ID. The endpoint then reads that child in place of the organization the key was created in.

**With a key that lacks either property,** cross-organization reads are closed. The only value it may send as `organization_id` is its own organization's ID, and any other organization yields a 404.

**With a key that has no organization of its own,** `organization_id` stops being optional and must accompany every request.